To learn which profile and which restriction or ban an organization webhook (Claude API beta) refers to, read the IDs in its `data` object, since full objects aren't included:

```json
{
  "type": "user_profile.enforcement_action_opened",
  "id": "uprof_011CZkZCu8hGbp5mYRQgUmz9",
  "enforcement_action_id": "enac_011CZkZEq4TnWb7xLfRgPm2v",
  "organization_id": "org_011CZkZBj9RsYd3wNcHvKq6t"
}
```

Here `id` names the profile and the `enac_` value names the action. The envelope around `data` has `type: "event"`, `created_at`, and its own `id`, such as `whe_4f2a9c1e7b3d5a8f0e6c2b9d1a7f3e5c`. This is the format of user profile events, which Anthropic doesn't send because delivery isn't live.